A game designer is running a playtest night for a browser trivia game backed by her own server. Sixteen friends are coming, and each will log in with a Claude account. The login app hasn't been published yet.

Not all of them will get in. A new Sign in with Claude OAuth app (beta) starts in testing, where only the people under **Test users** on its **Settings** tab can sign in. That list holds up to 10 people, and the person who created the app is already a test user.

Anyone else sees a message that the app is in testing. If that person returns to the game, the app receives `access_denied`, so the game should show a clear explanation for that value. To admit any Claude user, she publishes the app with **Submit for review** and waits for the **Active** status.